Is a beta header needed before Claude Sonnet 5, Claude Opus 5.5 or Claude Haiku 5.5 will think between tool calls on the Messages API? None is listed as required, since interleaved thinking has Available status on those models and is on by default as part of adaptive thinking. The requirement falls on Claude Opus 4.5 and Claude Haiku 4.5 only. Those two interleave with deprecated extended thinking plus the header `interleaved-thinking-2025-05-14`.